Administrators can track from a device-management script how far each computer has come in moving Claude Desktop from a cloud provider to Claude Enterprise. The record is kept per user, so scripts running as root or SYSTEM have to visit every user's own data folder. The right folder is `Claude`, used by Claude Enterprise, and `Claude-3p` is the wrong place to look. From version 4.16336.0 onward, Claude Desktop keeps that record, with `schemaVersion` `1`, in `history-import-status.json`.